# How to sign Windows users in to an Entra-protected MCP server without a Connect press

This procedure is for Claude Desktop on 3P and a remote (`http` or `sse`) entry in `managedMcpServers` that uses Bring your own client OAuth, meaning an OAuth client that your organization registered. It combines `oauth.autoConnect` with `oauth.authFlow`.

1. **Check the tenant.** The broker flow works with commercial and GCC tenants only.
2. **Prepare Entra.** Each device must be Entra-registered, and the app registration must list the broker redirect URIs. Macs that use the same entry also need Company Portal.
3. **Set `authFlow` to `broker`.** The setting takes `browser` (the system browser, which is the default) or `broker` (the operating system's identity broker). On Windows, auto-connect with Entra ID calls for `broker`. The broker can also satisfy Conditional Access policies that demand a compliant or managed device, or token protection.
4. **Fill in `tenantId`, `clientId` and `scope`.** The broker needs all three. They also meet the needs of `autoConnect`, which requires `clientId`, `scope`, and a sign-in server given as `tenantId`, one `authorizationServer`, or `authorizationUrl` with `tokenUrl`. Its `scope` must include `openid` unless `authFlow` is `broker`. An entry that misses these requirements is not loaded.
5. **Turn on `autoConnect`.**

```json
{
  "name": "example-server",
  "transport": "http",
  "url": "https://mcp.example.com/mcp",
  "oauth": {
    "mode": "byo",
    "clientId": "<client-id>",
    "tenantId": "<tenant-id>",
    "scope": "api://<app-id>/<scope>",
    "authFlow": "broker",
    "autoConnect": true
  }
}
```

People are now signed in automatically whenever Entra can do so with no prompt, and they press Connect when it cannot. The account must have the same user name or email address that the person has in Claude. When automatic sign-in fails, read `main.log` for the reason. Where no broker is available, as on Linux, sign-in goes through the system browser.